**Q: I do FinOps and just need rolled-up usage and cost numbers for Claude. Which API, and can I borrow the security team's compliance key?**

Anthropic has two analytics APIs for this: the Claude Enterprise Analytics API and the Claude Code Analytics API. Each returns aggregated usage and cost figures, and they're aimed at IT, FinOps, and platform teams like yours.

Borrowing the key won't work out. The analytics APIs use different keys from the Claude Compliance API, and the two families are provisioned separately, so having the Compliance API set up doesn't mean analytics access is in place. The Compliance API also wouldn't give you the shape of data you want: it returns per-event records for security, legal, and compliance teams rather than aggregates.